Match recaps for an amateur football league are written by the Claude API and judged by one volunteer who skims them. Parents want them sooner after the whistle, and the developer wonders whether speed work is possible with no real test of quality.

Much of it is. Without an eval (a test of answer quality), `/claude-api latency-optimize` can still profile where the time goes, list options and propose diffs. It says once that the eval is missing and offers `/claude-api build-eval` once; on a yes, building the eval continues in the same session.

The limits are firm until then. No change is safe unchecked, caching and streaming included, because every workload differs. Nothing is called a win, no seconds are quoted as a gain unless they were measured, and any timings are labeled "quality not checked".